A manufacturer syncs its HR system with its Claude Enterprise organization on claude.ai, so that leavers lose access without manual work. The integration developer is now handling a departing department head who is also an organization admin, and he is looking for the request that removes her.

The Admin API gives Claude Enterprise organizations member and invite endpoints, called with an Enterprise Admin API key created in claude.ai. Removing an organization admin is outside what it can do for these organizations. Admins are removed in claude.ai organization settings at https://claude.ai/admin-settings.

The sync should treat admins as a separate branch: when a leaver is an admin, it raises a task for someone to complete the removal on that settings page. Code borrowed from a Claude Console setup can mislead him here, since Console organizations generally can remove admins through the API with the right credential.